**Configuring thinking: which TypeScript Agent SDK option to use**

For thinking configuration in a TypeScript Agent SDK `query()` call, the option to reach for is `thinking`. Existing code may contain an older numeric option that capped how many tokens the thinking process could use. That older option is marked deprecated in favor of `thinking`, which makes it a candidate for migration wherever it still appears. Its name is `maxThinkingTokens`.